Anthropic's internal research on scientists and AI drew on interviews with researchers across chemistry, physics, biology, and computational fields. It found that 91% of scientists wanted more AI in their research. It also found that 79% named trust and reliability as their number-one barrier to adoption. Anthropic reports both results in the foreword of its Claude Science product guide.